**Q: How do I prove that my 1M context setup for Claude Desktop really works through our LLM gateway?**

Start a new Claude Desktop session that uses the 1M context window, then read the gateway's logs. Confirm there that requests above 200K input tokens succeed.

A second check applies if you use `supports1m` or marked the model as supporting 1M tokens in the gateway's model list. In those setups, also confirm that requests carry the `context-1m-2025-08-07` value in the `anthropic-beta` header.

The size check has a reason behind it: if the gateway rejects the header value with a `400` whose message contains `context-1m-2025-08-07`, the session resends the request without the value and assumes a 200K-token window.